Henrik, a QA engineer, asked Claude from the public `#qa` channel to post a question in `#design`. He keeps flipping between channels to catch the designers' answers and is surprised that Claude never replies to them there.

Claude Tag, which is Claude working inside Slack channels, handles the watching. When asked from a channel, Claude follows the thread it posted into, so replies there reach the session Henrik asked in. Claude reads them and responds in his `#qa` conversation, not in the `#design` thread. Replies don't reach it while the conversation where he asked includes guests or is shared with another organization.

A one-to-one DM works differently. Had Henrik asked from a DM with Claude, replies under the post would not reach that DM, and he would follow up by replying in the DM.